**Quality control when a whole team builds: Miro's approach to Claude Cowork**

Claude Cowork gives Claude access to a user's local files and lets it complete tasks autonomously. At Miro, the collaborative workspace company, more and more colleagues began building their own Cowork workflows. In a Q&A with Miro's Cowork champions, Anthropic asked how they keep quality and trust high as that happens.

Kate Hostetler, Senior Product Marketing Manager at Miro, started from a limit of scale: once an entire team is building, nobody can personally check every output. Standards therefore cannot sit in one person's head or in a review step at the end. She said they "have to live in the skills themselves, so they travel with the work no matter who runs it," and she called Miro's shared skills "a critical piece of team infrastructure."

A skill gets a quality pass before it rolls out team-wide. Hostetler listed three questions:

1. Does it cite sources?
2. Does it respect data boundaries?
3. Does it conflict with another skill?

Traceability is a further rule. Every factual claim must lead back to a real source, and for Hostetler's team Claude is required to add a link showing where each claim came from, be it a Slack message, a doc or a webpage. She said checkability grows in importance as the number of builders rises, and that a human still makes the final call on anything external.

Nicole Judson, Miro's Influencer Marketing Manager, gave two grounds for trusting the output: the high level of specificity she has built in, and the fact that humans never leave the loop. In her words, "Cowork handles the volume, but every high-stakes call still comes to me."